A developer testing a trip-planning agent has run hundreds of trial conversations on Claude Managed Agents, some with memory stores (the beta feature for cross-session memory) attached. Since each new conversation starts blank, she assumed the old ones had vanished. She is surprised to learn their records still exist.

Two separate things are involved. By default, each Managed Agents session begins with a fresh context, so the agent doesn't carry over what it built up earlier. The session itself, though, is a stateful resource, and its transcript persists until she deletes it. A session ending does not remove that transcript.

To tidy up her test runs, she has to delete them herself. This persistence is part of the data-handling terms for Managed Agents, which are not eligible for zero data retention (ZDR) except when self-hosted under Legacy ZDR.